**Worked example: adding up one usage row**

The Claude API's beta endpoint Get Token Usage By Dimension (`GET /v1/organizations/analytics/usage`) returns rows in a `data` array. A row consists of `starting_at`, `ending_at`, `group` and `usage`. The first two bound the period, `group` carries the dimension values, and `usage` carries the metrics. Here is a row for September 2026 with the contents of `group` omitted:

```json
{
  "ending_at": "2026-10-01T00:00:00Z",
  "starting_at": "2026-09-01T00:00:00Z",
  "usage": {
    "cache_creation": {
      "ephemeral_1h_input_tokens": 0,
      "ephemeral_5m_input_tokens": 0
    },
    "cache_read_input_tokens": 3200000,
    "output_tokens": 891000,
    "requests": 128,
    "server_tool_use": {
      "web_search_requests": 10
    },
    "total_tokens": 5375500,
    "uncached_input_tokens": 1284500
  }
}
```

Input is reported in three places. `uncached_input_tokens` counts uncached input, `cache_read_input_tokens` counts input read from the cache, and `cache_creation` counts input for cache creation in two subfields, `ephemeral_1h_input_tokens` and `ephemeral_5m_input_tokens`. Generated text is counted in `output_tokens`.

`total_tokens` covers all token types, which the numbers confirm:

- Uncached input: 1,284,500
- Cache reads: 3,200,000, for a running sum of 4,484,500
- Cache creation: 0
- Output: 891,000, for a final sum of 5,375,500

The other two metrics count requests rather than tokens, so they play no part in that sum. `requests` is 128, and `server_tool_use.web_search_requests` is 10. `requests` can be null, and for sandbox or code-execution events it counts execution spans rather than HTTP requests. `total_tokens` is also the value that the default `order_by` sorts on.